Beta headers on Claude Platform open up experimental features and new model capabilities before those become part of the standard API. One example is `interleaved-thinking-2025-05-14`. On the Messages API, it lets Claude Haiku 4.5 and Claude Opus 4.5 use interleaved thinking, which is reasoning between tool calls, when it is paired with the deprecated extended thinking.